`classic-scopes.md` is a reference file in the OAuth skill of the Zoom plugin, a partner-built Claude plugin kept at `partner-built/zoom-plugin` in the anthropics/knowledge-work-plugins GitHub repository. Its full path is `partner-built/zoom-plugin/skills/oauth/references/classic-scopes.md`. The file lists Zoom's classic OAuth scopes, including the `contact_center_*` scopes for Zoom Contact Center. Each entry gives the scope name, a short description and the APIs associated with it. The content is attributed to Zoom's own page at developers.zoom.us/docs/integrations/oauth-scopes/.